**ESC key not working for Claude Code in IntelliJ or PyCharm**

Users who run Claude Code inside a JetBrains IDE (IntelliJ, PyCharm) may find that the ESC key does not work. The fix takes three steps: open Settings → Tools → Terminal, click "Configure terminal keybindings", and remove the shortcut called "Switch focus to Editor". These instructions appear in `troubleshooting.md`, the Claude Code Troubleshooting Guide in Anthropic's GitHub repository `anthropics/claude-code-monitoring-guide`.